**Handling both cases with `prefix_mismatch_behavior` unset**

`prefix_mismatch_behavior`, when unset, leaves the result of a failed prefix check to the model, and on Claude Fable 5.1, Claude Opus 5.5, Claude Sonnet 5.5, and Claude Haiku 5.5 that can be a 400 error or no error. A test that edits `system` reveals the case for one request and predicts nothing afterward. Code on the Claude API should therefore catch the 400 error and also watch for failing thinking blocks that reach Claude, which `input_transformations` lists under the beta header `thinking-binding-controls-2026-08-01`.